**Setup stages for Claude on Google Cloud (Google managed)**

Claude Models on Google Cloud (Google managed), the service in which Google operates the Claude models, is set up in three parts:

1. Someone gets the Google Cloud project ready, which happens once.
2. Each person gives their own account access.
3. Each person points the app they use, Claude Code or Claude Desktop, at the project.

For Claude Code, setup is complete when it answers a message and the `/status` command shows the project ID.